`cmek_key_network_blocked` is an `error_code` that the Claude Enterprise Plugins API sends with status `400` when the organization's customer-managed encryption key is unavailable. Its companion code, `cmek_key_disabled`, has the same status and also reports an unavailable key. Four kinds of request return one of the two codes during that time: downloading a version's archive, creating a plugin, creating a version, and changing the served version, which is the version that members receive.